Four models spend tokens at a moderate level when a Messages API request gives no instruction: Claude Haiku 5.5, Claude Sonnet 5.6, Claude Opus 5.5 and Claude Opus 5.6 all fall back to `medium`. Any other Claude model with effort support, such as Claude Fable 5.2 or Claude Opus 5, falls back to `high`. These fallback values are the default levels of the effort parameter, the control for token spending.